**Q: I extracted the data embedded in a hillclimb `report.html` and diffed it against `state.json`. They don't match. Why?**

The embed differs from `state.json` in two ways.

First, strings of 1 KB or more that repeat across transcripts are stored once in a map called `strtab`, and each occurrence becomes a reference of the form `"\u0001S:<key>"`. That map exists only in the embed and never in `state.json`.

Second, tool payloads over 24 KB are clipped in the embed, with a pointer to the trace file. A diff will therefore show references where long repeated strings were, and shortened text where large tool payloads were. Follow the pointer to the trace file when you need a clipped payload.